"Does the conversation disappear once the job finishes?" asks a developer whose autonomous agent drafts weekly newsletters for a cycling club. She had assumed that each run was throwaway and wrote no cleanup step.

Her agent runs on Claude Managed Agents (beta), where that assumption is wrong. A session, meaning a running agent instance that performs a specific task, is a stateful resource. Its transcript persists until she deletes it, so removing old newsletter runs is an action she has to take herself.

The data retention terms are also specific. Claude Managed Agents is not eligible for zero data retention (ZDR). There is one exception: self-hosted Managed Agents under Legacy ZDR. Her sessions run in an Anthropic-managed cloud sandbox rather than a self-hosted one, so the exception does not cover them.